**Default model and token limit in the Python sublease example**

*I remember summarization samples with tiny output limits. What does Anthropic's legal example actually send?*

Anthropic's legal summarization guide defaults to `claude-opus-5-6` (Claude Opus 5.6) and a `max_tokens` of 16000. With the Python SDK, where `prompt` is the string holding your instructions and the agreement text, the call looks like this:

```python
client = anthropic.Anthropic()

response = client.messages.create(
    model="claude-opus-5-6",
    max_tokens=16000,
    system="You are a legal analyst specializing in real estate law, known for highly accurate and detailed summaries of sublease agreements.",
    messages=[{"role": "user", "content": prompt}],
)

summary = next(block.text for block in response.content if block.type == "text")
```

The `system` parameter sets the legal analyst role, and the prompt travels as a single user message. The last line walks through the content blocks of the response and returns the text of the first one whose type is `"text"`.